**I was under the impression that `subscribe` and `listChanged` come as a pair for MCP resources. My server can only report updates to single resources. Do I have to implement both?**

No. The two flags on the `resources` field of `ServerCapabilities` can be declared independently in the Model Context Protocol (MCP) 2026-07-28 schema. Your case, subscription to individual resource updates only, is:

```json
{ "resources": { "subscribe": true } }
```

A server that only supports notifications about changes to the resource list declares the other flag alone:

```json
{ "resources": { "listChanged": true } }
```

Setting both declares support for all resource notifications:

```json
{ "resources": { "subscribe": true, "listChanged": true } }
```

Both booleans are optional, so `{ "resources": {} }` is valid as well and declares minimum baseline support.